**Q: Claude gave me a due-diligence memo with three valuation scenarios. Am I done?**

Not yet. Treat Claude's first memo as a starting point, not the deliverable. The scenario ranges move with your discount rate, probability weights and dilution assumptions, so push on the inputs you would defend differently before the model shapes your number. One follow-up that stress-tests the valuation:

```
Rerun the scenario summary with a higher discount rate and a lower probability of success. Which scenario boundaries move the most, and at what inputs does the mid-range case stop holding?
```

Other follow-ups can ask Claude for the evidence behind a finding it inferred from the filings, or for the downside decision tree.